Some Claude Enterprise MCP tunnel deployments can't reach `api.anthropic.com`, and others can't be given a setup token, the credential that adds or revokes a certificate authority (CA) on the tunnel. The proxy, `mcp-proxy`, still needs a server certificate from a CA the tunnel trusts. If it's acceptable for the CA key to be in the deployment, the engineer creates the CA, which is the option named "Your own CA." If the key has to stay out, supplying your own server certificate takes precedence.